A startup's operations manager, who has no legal training, asks whether a team may use an AI tool. He would copy any date in the answer straight into the project plan.

Anthropic's claude-for-legal ai-governance-legal plugin anticipates this in its use-case-triage skill. A `[verify]` tag on "effective February 1, 2026" reads as a certain date to someone who doesn't know the tag. Claude therefore reads `## Who's using this` in the practice profile. If Role is Non-lawyer, an uncertain effective date, phase-in, threshold or deadline is replaced with "effective date: confirm with counsel" (or "threshold: confirm with counsel").

The uncertain items are collected in a final section titled "Things I'm not certain about — ask your attorney to confirm before relying on this:". Each lists what was said, what's uncertain and why it matters. Lawyer-role users keep the inline `[verify]` tags.